**Applying plugin changes in Claude Code without a restart**

Pending plugin changes can take effect in a running Claude Code session through `/reload-plugins`, which reloads all active plugins, reports a count per reloaded component, and points out any load errors. Sometimes it prints a warning and skips instead. That happens when reloading would alter the set of loaded MCP tools and invalidate the prompt cache, and passing `--force` overrides the skip.